**Finding Slack's IDs in a Claude Tag channel update response**

Values like `C0456EFGH` and `T0123ABCD` identify a Slack channel and its workspace. After a Claude Tag channel update through the Claude API, they appear as `channel_id` and `workspace_id` in a nested object:

```json
"slack": {
  "channel_id": "C0456EFGH",
  "workspace_id": "T0123ABCD"
}
```

Beside that `slack` object, the example 200 body of the beta Update Slack Channel endpoint includes `settings`, `sources`, `id`, the timestamps `created_at` and `updated_at`, and `type` set to `"slack_channel"`.